# Design note: confining Claude Code's reads to the working directories

**Goal.** Claude's file tools should read only inside the working directories, meaning the folder where Claude Code started plus the ones added to it, whichever permission mode a session uses.

**Decision.** Turn on `permissions.blockReadsOutsideWorkingDirectories`, which needs Claude Code v2.1.257 or later:

```json
{
  "permissions": {
    "blockReadsOutsideWorkingDirectories": true
  }
}
```

**Behavior.** Calls to `Read`, `Grep`, `Glob` and `LSP` on outside paths are denied in every permission mode, `bypassPermissions` included. Claude Code then tells Claude to ask the user to add the directory with `/add-dir`. Without the key, which is a Boolean and unset by default, outside reads follow the permission mode.

**How settings files combine.** One `true` in any settings file switches the block on. Writing `false` equals leaving the key unset, so it cancels nothing. A repository can therefore enable the block for itself, but it cannot remove a block that the user set.

**What remains readable.** Claude Code keeps access to files it needs itself, for example the user's skills, plugins, rules, agents, commands and the `CLAUDE.md` memory file under `~/.claude/`.

**Known limit.** Shell commands are not refused the way file tool calls are.

**Known cost.** Some Bash commands cannot be traced by the shell parser, such as one that changes directory more than once or one that runs a subshell. These raise a permission prompt even in `bypassPermissions` mode, and even when every path they name is inside the working directories. The prompt is skipped when the command runs in the sandbox and the sandbox enforces the block.